Logging `err.Error()` after the Claude API returns an error status already records two useful details in the Anthropic Go SDK: the status code and any request ID. A program that wants the ID as a separate value, for example to quote it when working through a problem with Anthropic support, can read it from the API error. The SDK takes it from the response headers and stores it in the `RequestID` field of `*anthropic.Error`.

```go
println(err.Error()) // status code and any request ID, for an error status

var apierr *anthropic.Error
if errors.As(err, &apierr) {
	id := apierr.RequestID
	println(id)
}
```